**I can rename some of our Claude Enterprise groups through the API, but others give me a 400 with the same key. What's different about them?**

Look at each group's `source_type`. A value of `"direct"` means your enterprise created the group itself, either in claude.ai organization settings or through the Admin API. Direct groups work with every group endpoint.

A value of `"scim"` means your identity provider provisioned the group and owns it. The Admin API lets you read such a group but not modify it. Renaming it, deleting it or changing who belongs to it returns 400, even when the key has `write:rbac_groups`. The group list at `GET /v1/organizations/rbac_groups` includes `source_type`, so a script can skip the `"scim"` ones before attempting writes.